If RNA velocity points the wrong way, the fix is to set root cells by hand, since the cause is a wrong root assignment. If no velocity signal appears at all, low unspliced counts are to blame, and the remedy is to check sequencing depth and use kb-python (kallisto|bustools), which produces spliced and unspliced counts. Both diagnoses come from the troubleshooting table in the veloVI reference of the scvi-tools skill, which ships in Anthropic's bio-research plugin.